**Q: I read through the expansion-kickoff SKILL.md and it's thin. Am I right that the real EOR-versus-entity material is kept in some other skill?**

Correct. In the employment-legal plugin of Anthropic's claude-for-legal repository, the detail lives in a reference skill named `international-expansion`. That skill holds the detailed EOR (employer of record) vs. entity framework, the cross-functional questions, the briefing templates and the schema for the tracker. The `expansion-kickoff` skill, which starts an expansion project for a new country, points there and says to load `international-expansion` before doing substantive work.